Marcus leads a four-person engineering team at a travel startup and is writing an onboarding note for new hires who work with the Claude API. Under the heading "When you're stuck," he has so far written only "ask Marcus," which fails whenever he is on leave. He wants to list how a developer can contact Anthropic directly.

Claude API users have two ways to reach Anthropic's Support team, and his note can give both:

- **Claude Help Center:** click the message icon in the bottom right.
- **Claude Console:** click your initials in the lower left corner of your account, then click "Get help."

Both lead to the Support team. The corners differ: bottom right in the Help Center, lower left in the Console.